**Q: Who should get the really technical AI training, and what goes in it?**

A: Power users should, according to Anthropic's Enterprise AI Transformation Guide, which describes them as an organization's AI champions. The guide says they deserve deep technical training in three areas: advanced features, the nuances of prompt engineering, and sophisticated troubleshooting. This is one of the examples it gives of audiences needing very different learning journeys. Executives, by contrast, need strategic context for investment decisions rather than mastery of prompt engineering, and managers have the role of translating strategy into daily practice.